# Incident review: cost estimates failed before any message was sent

**Summary.** An invoicing service counted tokens through the Claude API's token counting endpoint before each Messages call. After the team switched to a Claude model that doesn't support forced tool use, the counting step returned a 400 `invalid_request_error`:

```text
tool_choice: type "tool" and "any" are not supported for this model.
```

**Cause.** Forced tool use means setting `tool_choice` to `{"type": "any"}` or `{"type": "tool", "name": "..."}`. Models without this capability reject both values, and the token counting endpoint applies the same rule. The values they accept are `auto`, the default, and `none`.

**Repairs.** The service forced tools in three places for three different reasons, so each moved to `auto` with its own replacement:

1. The lookup step needed Claude to call a customer search tool. The team now requests that tool in a `user` message, and the code verifies that the response contains the call.
2. The update step forced a tool so that its inputs would match a schema. Strict tool use now keeps those inputs schema-valid.
3. The summary step used a tool only to receive JSON. Structured outputs now give the response itself a fixed JSON shape.

**Follow-up.** While reviewing other tool errors, the team added a log parser for a related 400. When a request includes an Anthropic-defined tool type that the model doesn't support, the message names the model and the refused type, and it gives the accepted types after `Did you mean one of`. On the Claude API, Claude Opus 5.5 produces a message starting `'claude-opus-5-5' does not support tool types: computer_20251124.` when sent that version. The parser now surfaces the accepted list in alerts.